**Q: I'm new to the commerce-agents repo and a bit nervous about one case. What happens if the model asks to show a product id that no tool ever returned?**

The component's enrich hook handles it. In anthropics/commerce-agents, that hook is the server-side step that joins facts onto a presentation tool call from records tools returned in the session. An id without provenance is dropped, and the hook appends a note that names it, which the model reads. The remaining ids carry on. When nothing is left after the drop, the hook raises `PresentationRefused`. How that refusal comes back depends on its content: it returns as a held call when it names a gate, and as an error otherwise.